Later revisions of a lesson are re-rendered from working files that the teacher never sees, namely the `.html` and `lesson.json` files written beside the Word documents. For that reason Claude is instructed to leave all of the render script's output where it lands and to render straight into `$OUTPUT_DIR`. The instruction belongs to the Word path of the `k12-lesson-plan-creation` skill (anthropics/k12-teacher-skills), whose script is `render_all.sh`:

```bash
bash scripts/render_all.sh lesson.json "$OUTPUT_DIR"
```